**Q: Don't want to maintain a fallback list in ClaudeForFoundationModels. Can the server choose?**

Yes. A fallback is a model on which the API retries a request that the requested model declined. In this beta Swift package, pass `fallbacks: .serverDefault` to `ClaudeLanguageModel` to use the requested model's default fallback configuration:

```swift
ClaudeLanguageModel(name: .opus5_5, auth: auth, fallbacks: .serverDefault)
```

`auth` is your credential. The API then picks the fallback that's recommended for the policy area of the refusal. This doesn't guarantee an answer: for an area with no recommended fallback, the refusal stands.